**Leaving room to think after a port from Claude Sonnet 5.5**

A limit sized for a request without up-front thinking didn't have to cover that thinking. Claude Sonnet 5.5 requests using the `between_tools` thinking type are in that position. Once they target Claude Opus 5.6 through the Messages API, thinking is on and its tokens count against the same cap as the visible output. The cap should go up, for instance from 4096 to 16000. The field to edit is `max_tokens`, which Java and PHP spell `maxTokens` and which C# and Go spell `MaxTokens`.